**Quick check: the Pyright behind Claude Code's pyright-lsp plugin is the one in Microsoft's GitHub organization, and it ships on both npm and PyPI?**

Correct on both counts. Pyright, the Python language server that the pyright-lsp plugin uses, has its GitHub repository at `microsoft/pyright`, and it is published under the package name `pyright` on npm and on PyPI, the Python package index. The plugin's README links to all three locations:

- npm: https://www.npmjs.com/package/pyright
- PyPI: https://pypi.org/project/pyright/
- GitHub: https://github.com/microsoft/pyright

The plugin and the language server live in different places. Anthropic keeps pyright-lsp in the `plugins` folder of `anthropics/claude-plugins-official`, while Pyright's own repository is `microsoft/pyright`.